A graduate student in human-computer interaction wants to watch Claude operate a Mac from a one-line instruction. She has a disposable macOS virtual machine ready, which matters because the agent she is about to run controls the real mouse, keyboard and screen with no safeguards, and running it outside a VM is strongly discouraged.

The computer-use-best-practices quickstart in Anthropic's claude-quickstarts repository takes the task as a quoted string on the command line:

```bash
python -m computer_use "open TextEdit and type hello world"
```

The command opens an interactive session. Two things happen before any work on the task: the program prints a safety banner, and it checks macOS permissions. The terminal needs Screen Recording for screenshots and Accessibility for mouse and keyboard control. After the banner and the check, the agent enters its loop of model responses and tool calls.